Anyone who wanted to use Claude Code with Amazon Bedrock powered by Mantle could do so from April 7, 2026, when version 2.1.94 added the support. Turning it on was a matter of one environment variable set to the value `1`. The full assignment is `CLAUDE_CODE_USE_MANTLE=1`.